tiny-design is one of the components in the Tiniest Cloud plugin for Claude, listed in the marketplace on claude.com. It deals with how apps, websites, dashboards, presentations and forms built for Tiniest Cloud should look and feel. Among the topics its description names are a direction chosen for the product and its industry, palette and type, layout and balance, and motion.